# Migration Note: Replacing Anthropic's `pptx` Skill with an Uploaded Skill

Suppose a Python service already produces slide decks through the Claude API's Messages endpoint with an Agent Skill, a folder of instructions, scripts, and resources that Claude uses inside the code execution environment. Its current call runs on claude-opus-5-6 and relies on the PowerPoint Skill that Anthropic built:

```python
client = anthropic.Anthropic()

response = client.messages.create(
    model="claude-opus-5-6",
    max_tokens=4096,
    container={
        "skills": [{"type": "anthropic", "skill_id": "pptx", "version": "latest"}]
    },
    messages=[
        {"role": "user", "content": "Create a presentation about renewable energy"}
    ],
    tools=[{"type": "code_execution_20250825", "name": "code_execution"}],
)
```

The team has since uploaded a Skill of its own and wants to switch to it.

**What stays.** Everything outside the single Skill entry is untouched. Pre-built and uploaded Skills plug into the Messages API the same way: one `container` layout, one dependency on the code execution tool, one execution environment. Origin and management are the only things that separate them.

**What changes.**

1. `type` moves from `anthropic`, the value for Skills that Anthropic pre-builds and maintains, to `custom`, the value for Skills that a developer uploaded.
2. `skill_id` moves from a short name to a generated identifier. Anthropic's Skills go by `pptx`, `xlsx`, `docx`, and `pdf`; an uploaded Skill has an ID shaped like `skill_01AbCdEfGhIjKlMnOpQrStUv`.
3. `version` needs an edit only if it was pinned. The value `latest` is valid for both sources. A date such as `20251013` is the pinning format for Anthropic Skills, so it must give way to a version ID shaped like `skver_01AbCdEfGhIjKlMnOpQrStUv`.

The replacement `container` argument, with the team's real ID substituted for the sample one, reads:

```python
container={
    "skills": [
        {
            "type": "custom",
            "skill_id": "skill_01AbCdEfGhIjKlMnOpQrStUv",
            "version": "latest",
        }
    ]
},
```